**Q: Our eval for the interactive assistant passed after we lowered effort. I figure that clears the same change for our nightly Claude API job too?**

It does not. An eval validates only the traffic class it covers, a traffic class being a distinct workload such as an interactive path or a nightly job. Your passing result speaks for the assistant alone. Lowering effort is a tradeoff lever, one that exchanges cost for intelligence, like budgets, model choice and multi-model architectures. On a path that the eval does not cover, such levers are treated as if no eval existed, and `/claude-api cost-optimize` marks them "needs an eval before applying". The nightly job needs eval coverage of its own before you change its effort.